**I left `ant beta:sessions connect` to halt a runaway agent, but it kept working. What did I miss?**

*Hit Ctrl+C, got my shell prompt back, and later found the task had carried on.*

Ctrl+C only detaches your terminal, and so does Ctrl+D on an empty input line. The Managed Agents session continues on without you. The key that stops the running agent is Esc, which sends a `user.interrupt` event.

To fix it now, attach again and press Esc:

```sh
ant beta:sessions connect <session-id>
```

Reconnecting reloads the full history, so you can read everything the agent did while you were away. If the session has since become `terminated` or been archived, the view is read-only.